Deciding which prompt to deploy can rest on data: a team runs test suites, grades response quality, and compares outputs next to each other. Test cases can be generated automatically, so that prompts are tried against real-world scenarios. Anthropic provides these capabilities for evaluating model responses in the Anthropic Console, alongside its tools for writing and optimizing prompts.